**`provider_config.gcp` in `anthropic_beta_external_storage`**

`provider_config.gcp` is the block of the `anthropic_beta_external_storage` resource, in the beta Anthropic Terraform provider, that describes a Google Cloud Storage bucket. It has three optional string attributes: `bucket_name`, `project_number` and `region`. The resource as a whole stands for a bucket in your organization's own cloud account, to which Anthropic writes inference data from each attached workspace. Its parent attribute, `provider_config`, is required and cannot be updated in place, so changing it destroys and re-creates the resource.

```terraform
resource "anthropic_beta_external_storage" "example_beta_external_storage" {
  provider_config = {
    gcp = {
      bucket_name    = "acme-safety-retention"
      project_number = "<project number>"
      region         = "us-east5"
    }
  }
}
```